**When the platform has no such figure**

Zero is never the value for a figure that a commerce platform does not provide. The backend returns `None` and attaches a `note`. Where the platform has no object for alerts or issues, there are two permitted routes: derive them from stock and orders, or send back an empty result with a `note`. These are the instructions `/scaffold-commerce-agent` (commerce-builder plugin, anthropics/commerce-agents) gives Claude. For gaps that affect the whole store, it directs that `get_merchant_context` hold a `limitations` list of `DataLimitation`.